**Is Google's auth library named the same in PHP and Ruby?**

*I set up Claude Models on Google Cloud (Anthropic managed) in PHP with `google/auth`. Now I'm doing Ruby. Same dependency name, same class?*

Same idea, different names. Each language installs a Google auth library beside the Anthropic SDK. Ruby's gem is `googleauth`, one word:

```bash
gem install anthropic googleauth
```

```ruby
client = Anthropic::GoogleCloudClient.new
```

For comparison, the PHP setup uses `google/auth` and a class called `Client` inside the `Anthropic\GoogleCloud` namespace:

```bash
composer require anthropic-ai/sdk google/auth
```

```php
use Anthropic\GoogleCloud\Client;

$client = new Client();
```

Ruby puts "GoogleCloud" in the class name, while PHP puts it in the namespace. Both clients are in beta; use the latest SDK release in each language.